**Probe SDK Sample Validation and Drift Notes (Zoom plugin for Claude)**

"Probe SDK Sample Validation and Drift Notes" is a reference file in the Probe SDK skill of the partner-built Zoom plugin for Claude, a plugin for planning, building, and debugging Zoom integrations. It lives in the GitHub repository anthropics/knowledge-work-plugins at `partner-built/zoom-plugin/skills/probe-sdk/references/samples-validation.md`. The notes were checked against one sample repository, `zoom/probesdk-web`. They record the lifecycle and architecture patterns that the sample confirmed, the contradictions and drift found between the docs and the sample, and a short set of recommendations.